Amazon Bedrock gives Ruby developers two paths to Claude, identified by endpoint name, and the Anthropic Ruby SDK supplies one client per path. If the application targets `bedrock-mantle`, the class to use is `Anthropic::BedrockMantleClient`. If it instead calls the `InvokeModel` API on `bedrock-runtime`, the matching class is `Anthropic::BedrockClient`. The first needs the `aws-sdk-core` gem installed and the second needs `aws-sdk-bedrockruntime`.